A single phrase that the business owner would not use can undo an outreach message that is otherwise good. On that reasoning, Anthropic's small-business plugin has Claude hold each draft up against the never-uses list kept in the shared voice profile. This comparison is the last of the four fast checks in the Slop Test, the review file that belongs to the plugin's outreach-composer skill.